**Endpoints supported by Linked billing**

Linked billing, the beta Claude Platform OAuth feature that charges Claude API requests to a customer's own Claude organization, works on some endpoints only:

| Endpoint | Can bill a customer |
| --- | --- |
| Messages API (`/v1/messages`) | Yes, except with billable code execution |
| OpenAI SDK compatibility (`/v1/chat/completions`) | Yes |
| Message Batches | No |
| Claude Managed Agents | No |

To ask for another endpoint to be supported, contact Anthropic support.